**Q: I'm not an engineer. What would I use one of the redesigned Claude projects for?**

Anthropic's November 30, 2026 announcement of the Team and Enterprise beta gives two examples from knowledge work. One is launch preparation: you ask Claude to prepare for a launch, and it builds the launch page, writes the support FAQ and drafts the announcement email, each in a separate thread (a parallel piece of work inside the project). The other involves support data. You upload a support ticket export and ask for the 10 most common integration mistakes, and Claude writes them up in the project so that later threads can build on them.